**Q: For the PubMed benchmarking step, Claude just picks the comparison papers itself with no input from me, doesn't it?**

No, you are meant to be consulted. In the literature benchmarking phase (Phase 8) of the Optimization Function Selection reference, part of the scientific-problem-selection skill in Anthropic's bio-research plugin, Claude is given three questions to put to the user. It asks which papers should be analyzed as benchmarks. It asks which search terms capture the field's impact exemplars, meaning papers you consider high-impact. It also asks whether there are specific journals or authors whose framing you would like to emulate.